**Q: What does the invention-intake skill in Anthropic's claude-for-legal repository look at first when I hand it a disclosure?**

It starts with your practice profile, before the disclosure itself. The `/ip-legal:invention-intake` skill, a first-pass screen for invention disclosures in the ip-legal plugin, tells Claude to read this file first:

```
~/.claude/plugins/config/claude-for-legal/ip-legal/CLAUDE.md
```

The practice profile is written by the plugin's cold-start interview and records details such as how the company approaches patent filing. If the file is missing, or if it still contains placeholders, the skill instructs Claude to stop and run the setup interview instead of screening the invention:

```
/ip-legal:cold-start-interview
```